# Briefing: what `detect-breaking-changes` covers in anthropic-sdk-typescript

**Subject.** The contributor rules in the CLAUDE.md of anthropics/anthropic-sdk-typescript describe a CI job named `detect-breaking-changes`. Everything below applies where CI runs that job.

**What it does.** The job checks the generated tests from a base against the contributor's branch.

**How the base is chosen.**

- When the repository has a `breaking-change-baseline` tag, that tag is the base. Otherwise the base is `main`.
- Where the repository also keeps a separate branch for the next release, a branch with commits of its own uses the commit where it left that branch instead. A break that is already there then doesn't fail it.
- If one of the branch's own commits has a `breaking-change-baseline-<name>` tag, that commit is the base.
- With neither a tag nor `main`, the job skips.

**What it misses.** CLAUDE.md warns that the job misses most breaks in hand-written API. It also misses all changed defaults and all newly rejected inputs. Contributors are told to call these out themselves.

**Why the gap matters.** The same file treats runtime behavior as the contract with users. A change at runtime that users could depend on counts as breaking even if every signature stays the same and no check sees it. Two related obligations follow for feature work: a feature that is switched off leaves requests, responses and errors as they were before it existed, and new implicit behavior comes with a way to turn it off.

**Reading a failure.** Suppose a PR targets a branch other than the one for the next release. If `detect-breaking-changes` fails the same way on that targeted branch, the break comes from that branch.